Setting up automation triggers, tasks, call settings and CRM integrations in Reply.io can be done from Claude rather than from the dashboard. So can managing mailboxes, warm-up, signatures, sending limits and domain blacklists. Both groups of tasks appear among the capabilities of Reply.io MCP for Claude, the Claude marketplace plugin that connects a Reply.io account to Claude.